**Q: Does opening a call with `.with_streaming_response` force me to read in chunks, or can I still get the whole thing or a normal message?**

Chunks are only one choice. The Anthropic Python SDK gives a `.with_streaming_response` response three families of reading methods:

- **Whole body:** `.read()`, `.text()`, or `.json()`
- **Piece by piece:** `.iter_bytes()`, `.iter_text()`, or `.iter_lines()`
- **The method's usual return object:** `.parse()`

For a normal message, call `.parse()`. On the async client, `AsyncAnthropic`, the syntax shifts: enter the block with `async with`, use `async for` on the `iter_` methods, and await the others.

```python
async with client.messages.with_streaming_response.create(
    max_tokens=1024,
    messages=[{"role": "user", "content": "Hello, Claude"}],
    model="claude-opus-5-6",
) as response:
    message = await response.parse()
```